**Wrong date on a PDF. Does PDF.net in Claude fix it directly, or do I go through Word?**

It fixes it directly. The PDF.net plugin for Claude, which connects the pdf.net service to Claude, edits PDFs in place. Its marketplace listing names changing text, fixing dates and filling forms as examples of such edits. The listing stresses that there is "no Word roundtrip," meaning you don't convert the PDF to a Word document, make the change there and convert it back. Converting a PDF to Word is still available in the plugin as a separate feature, but editing doesn't depend on it.